Pairing validation in Claude Managed Agents (beta) checks an agent's model against its advisor model at the moment the agent is saved. Two rules apply: the advisor, which the primary thread consults mid-turn, must clear a minimum capability bar, and the agent's model may not be more capable than the advisor. Models of equal capability can pair. A pair that breaks the rules gets a 400. The valid combinations mirror the executor-advisor table of the Messages API advisor tool.